Shell history is the only record of what a pet-insurance comparison site deployed to link its internal tools with Claude Enterprise, and that history lives on one laptop.

The MCP tunnel stack for Claude Enterprise ships as a Helm chart (Helm 3.19 or later) at `oci://us-docker.pkg.dev/anthropic-public-registry/charts/tunnel`. Helm commands name it with two identifiers, the chart version and the chart digest, both taken from the chart that the engineer verified:

```
oci://us-docker.pkg.dev/anthropic-public-registry/charts/tunnel:<chart-version>@<chart-digest>
```

The version follows the colon and the digest follows the `@`. The same form appears in `helm template` and `helm install`.

Each later change to the deployment needs both identifiers again. After deploying, the developer should write the version and the digest down beside `values.yaml`, so that whoever makes the next change finds them with the values and not on someone's laptop.